**Quick sanity check before I write IAM policies: is the role I set on my Bedrock agent the same role that the sandbox executes with?**

No. The IAM role in `execution_identity` on a Managed Agents agent on Amazon Bedrock (beta) is not the execution role of the session's sandbox, so don't treat the two as one setting.

What `execution_identity` does name is a role in your account that a session of the agent can take when the create-session request names no role of its own. You send it to `POST /anthropic/v1/agents` as `{"type": "aws_role", "role_arn": "<role ARN>"}`, and the returned agent object carries it in that form. A create-session request may still name another role.